The identity token in Workload Identity Federation (WIF) for the Claude API has two defining properties. Its issuer is the identity provider you already operate, and its lifetime is short. With SPIFFE, for example, SPIRE issues the token on demand as a JWT-SVID, an ordinary signed JSON Web Token. The workload presents that token to Anthropic's token-exchange endpoint, and a successful exchange returns a separate `access_token` that begins with `sk-ant-oat01-`.